Not every step of an agent's job needs the same intelligence. Forming a plan or making a judgment call usually justifies a larger Claude model, whereas carrying out an existing plan is frequently routine work that Haiku 4.5 can do, and occasionally so deterministic that no model call is required. Breaking a job apart along those lines and matching each part to the least expensive capable model on the Claude API is the routing pattern called task decomposition.